**New to MCP here. My client supports an optional extension that has no settings at all. How do I declare it, and can I use a short name like "oauth"?**

Put it in the `extensions` field of `ClientCapabilities`, the object describing what a client supports in Model Context Protocol (MCP) version 2026-07-28. Each key is an extension identifier, and each value is a settings object for that extension. With nothing to configure, the value is an empty object, which means support with no settings:

```json
{
  "extensions": {
    "io.modelcontextprotocol/oauth-client-credentials": {}
  }
}
```

A bare name like "oauth" won't do. Keys MUST follow the `_meta` key naming rules, and for extension keys the prefix is mandatory.